**Which header carries the search key?**

Mei supports three departments of a university, and each bought a different search API. She is setting up the bundled web search connector in Claude Desktop on 3P (third-party), which means `managedMcpServers` entries with `server` set to `websearch`, and she was about to paste each key straight into the configuration.

Every search provider except `custom` needs an auth header, and the header name differs:

- Brave: `X-Subscription-Token`
- Exa: `x-api-key`
- Tavily: `Authorization` (Bearer …)

An API key is a credential, so it should not be stored in the entry's `headers` field. Mei instead sets `headersHelper`, a script that prints the auth header as a JSON object to stdout. Her script for the Tavily department prints:

```json
{"Authorization": "Bearer <tavily-key>"}
```

The Exa script prints `{"x-api-key": "<exa-key>"}`, and the Brave script prints `{"X-Subscription-Token": "<brave-key>"}`.